**Q: Where do I see what PR Steward has cost us?**

There are two places, depending on the scope you want. PR Steward is the Claude feature that pushes commits to pull requests to address review feedback, and usage credits pay for its work.

For one repository, go to **Organization settings > Claude Ship** and click **Edit** beside the repository. That dialog shows the repository's estimated spend on PR Steward.

For the whole Claude organization, open claude.ai/analytics/pr-steward. That page gives the organization's estimated total over the last 30 days.

Both numbers are estimates, and the organization figure covers the last 30 days, so keep that window in mind when you compare it with anything else.